**The block `type` for Files API references in Ruby**

The outer `type` of a content block says whether a file from the Claude Files API is presented as a document or as an image. In a `client.messages.create` call from the Anthropic Ruby SDK, `"document"` fits a document such as a PDF and `"image"` fits an image. The `source` hash keeps the same shape in both. Here `pdf` and `photo` are results of `client.files.upload`, available without a beta header in SDK 1.64.0 or later.

```ruby
{ type: "document", source: { type: "file", file_id: pdf.id } }
{ type: "image",    source: { type: "file", file_id: photo.id } }
```